An engineer at a tool-rental chain plans to delete the old `X-Api-Key` rule from the outbound proxy, having read that Anthropic's SDKs now send keys as bearer tokens. One service, the damage-report writer, reaches Claude through Foundry.

That rule has to stay for the Foundry traffic. The Anthropic SDKs for API version `2026-10-21` moved API keys to `Authorization: Bearer <key>`, but Foundry is the exception: its key goes out in `X-Api-Key`. The exception covers:

- Python: `AnthropicFoundry`
- TypeScript: `apiKey` in `@anthropic-ai/foundry-sdk`
- C#: `AnthropicFoundryApiKeyCredentials`
- Go: `APIKey` in `foundry.ClientConfig`, or `ANTHROPIC_FOUNDRY_API_KEY`
- Java: `apiKey` on the `FoundryBackend` builder
- PHP: `Anthropic\Foundry\Client`
- Ruby: `Anthropic::FoundryClient`

The proxy therefore needs both rules: `X-Api-Key` for the Foundry client, and `Authorization` for services that use the standard client with `ANTHROPIC_API_KEY`.